**Create Bundle (Claude Tag, beta Organization API)**

Create Bundle adds a new Claude Tag Bundle to an organization through Anthropic's beta Organization API. A Bundle can hold Plugins, GitHub repositories, credentials and domains.

```
POST /v1/organizations/claude_tag/bundles
```

The new Bundle grants nothing and is not attached to anything. If the organization already has 400 or more Bundles, the request returns 400.